`auto-archive-newsletters.ts` (id `auto_archive_newsletters`) is an example listener, an event-driven TypeScript script, in the email-agent demo of Anthropic's claude-agent-sdk-demos repository. It listens for `event: "email_received"` and automatically archives newsletters and promotional emails. The handler lowercases the sender and subject, checks them for four keywords and returns early when none match.

```typescript
const from = email.from.toLowerCase();
const subject = email.subject.toLowerCase();

const isNewsletter =
  from.includes("newsletter") ||
  from.includes("noreply") ||
  from.includes("no-reply") ||
  subject.includes("unsubscribe");

if (!isNewsletter) return;
```